# Design note: keeping credentials away from sandboxed commands in Claude Code

**Problem.** The Claude Code sandbox, by default, keeps sandboxed commands away from paths named in `Read` deny rules. A policy whose deny rules name only `.env` files and `./secrets` still leaves most of the machine readable, `~/.ssh` and `~/.aws/credentials` among it.

**Design.** Three groups of keys go into managed settings, the policy the platform team deploys by mobile device management (MDM) or the admin console:

```json
{
  "sandbox": {
    "enabled": true,
    "enableWeakerNestedSandbox": false,
    "enableWeakerNetworkIsolation": false,
    "allowAppleEvents": false,
    "allowNestedUserNamespaces": false,
    "network": {
      "allowAllUnixSockets": false,
      "allowLocalBinding": false
    },
    "filesystem": { "allowManagedReadPathsOnly": true },
    "credentials": {
      "files": [
        { "path": "~/.ssh", "mode": "deny" },
        { "path": "~/.aws/credentials", "mode": "deny" }
      ],
      "envVars": [ { "name": "GITHUB_TOKEN", "mode": "deny" } ]
    }
  }
}
```

The `credentials` block denies reads of the two paths and strips `GITHUB_TOKEN` from the environment of sandboxed commands. `allowManagedReadPathsOnly` prevents an `allowRead` entry in an engineer's own settings from reopening a denied path. The six keys set to `false` are ones that an engineer's settings could otherwise turn on to weaken the sandbox.

**Remaining gaps.**

- Most other loosening settings have no managed-only lock. An engineer can still change `sandbox.excludedCommands`, which runs commands outside the sandbox, and `sandbox.filesystem.allowWrite`, which lets sandboxed commands write to more paths.
- Only the shell commands Claude runs are sandboxed. Hooks and local MCP servers run outside it, so hook and MCP settings restrict them.
- A command that an engineer types at the `!` prompt runs outside the sandbox, with the access they would have in any terminal outside Claude Code.